**Will Claude Opus 5.6 still know about the two floor plans from turn one when I send another plan several turns later?**

Yes. In a multi-turn conversation on the Claude API, every image from earlier turns remains accessible, so the new `user` turn carries only the new image, added the same way as before. In Python:

```python
new_turn = {
    "role": "user",
    "content": [
        {"type": "text", "text": "Image 3:"},
        {"type": "image", "source": {"type": "base64", "media_type": "image/png", "data": plan3_data}},
        {"type": "text", "text": "Is this similar to the first two?"},
    ],
}
```

The request as a whole still resends the conversation history, including the earlier turns and their images. Referencing Files API uploads by `file_id` keeps that growing payload small, except on Amazon Bedrock and Claude Models on Google Cloud (Google managed), which accept only base64 sources.